**Q:** My agent posts reports to a URL and ships orders to an address, both passed as strings in Claude's tool call. Now that we're moving to async tools on the Claude Messages API, a colleague wants that changed. To what?

**A:** Take those values from your own records. With async tools, a slow call gets `status: "running"` and its result arrives later, which gives injected text more chance to pass as a real result. A payee, address or URL shouldn't be used straight from Claude's call. Either have the tool take an ID and look the value up, or check the value against a list that you keep. This Python sketch shows both, using your own stores:

```python
address = orders[order_id].shipping_address   # look up by ID

if url not in ALLOWED_URLS:                   # check against your list
    return "Refused: URL is not on the list."
```